The developer of a moving company's Ruby quote agent assumes that saved replies never need editing, since the SDK tidies history. Then a streamed reply is refused midway, a backup model takes over, and the first model's thinking and tool call ride along in the next request.

`Anthropic::BetaRefusalFallbackMiddleware`, the beta client-side fallback middleware in the Claude Ruby SDK, removes only the `fallback` blocks that mark a handover. Python and TypeScript behave the same way. After a fallback partway through a stream, the app must leave out that turn's earlier blocks itself. The C#, Go, and Java SDKs show what they are, since those SDKs drop them automatically before the last `fallback` block: thinking blocks, `connector_text`, every `tool_use`, and each `server_tool_use` with no result.

PHP sits in between. It also removes unanswered `tool_use` blocks on streaming requests, and the developer leaves out the rest.